The `vsql-extension-builder` workflow, part of the VillageSQL Skills plugin listed in the Claude marketplace, generates final documentation for the VillageSQL (MySQL) extension it has built. That documentation includes a README, a TESTING guide and an account of known limitations that comes with upstream issue drafts. A structured closing summary is also part of the set.